**Can Claude send tokens or execute a swap for me through the Etherscan connector?**

It cannot. According to its Claude marketplace listing, every tool in the Etherscan connector is read-only. The tools retrieve public blockchain data, and the listing says each one "never signs transactions, moves funds, or modifies state." Sending tokens or making a swap would require signing a transaction and changing onchain state, both of which fall outside what the connector does. What Claude can do with it is look things up, such as an address's balance, its transfer history or the status of a transaction that was already submitted elsewhere.